**What the 2 MiB cap in Claude Code applies to**

Two mebibytes (2 MiB) is a size ceiling in Claude Code, and going past it triggers `Error: Settings file exceeds the 2MiB limit`. The unit in the message is MiB, written there as `2MiB` with no space. Claude Code counts this among its command-line errors, and the item that the ceiling applies to is the settings file.